`medium`, aiming for fewer than 10 agents, is the default workflow size guideline in Claude Code, the setting that advises how many agents a dynamic workflow should use. The exception is a Pro plan sign-in on Claude Code v2.1.271 or later, where the default is `small` (fewer than 5 agents). Until you pick a value, the `/config` row labels it as the default, and the workflow's `Running in background` line names the size in force.